**Fail-fast on malformed Claude responses in C#: what are my options?**

You have three, at different scopes. By default the Anthropic C# SDK throws `AnthropicInvalidDataException` only when you access a property that doesn't match its expected type, which is a rare case. To confirm upfront that a Claude API response is completely well-typed, you can validate one object by hand:

```csharp
var message = await client.Messages.Create(parameters);
message.Validate();
```

You can also enable the check for the whole client:

```csharp
AnthropicClient client = new() { ResponseValidation = true };
```

The third choice turns it on for a single method call and leaves the original client as it was:

```csharp
var message = await client
    .WithOptions(options => options with { ResponseValidation = true })
    .Messages.Create(parameters);
```

In these snippets, `parameters` is a `MessageCreateParams` instance.